**Adding a screenshot to a cached Claude agent conversation**

A user attaches the first screenshot to a conversation that was text-only until then, and the Claude API request stops hitting its cache. Changing whether images are present breaks the cache, and so does modifying tool use settings between requests. Neither vision nor tool use is incompatible in itself: both work alongside the feature in question, prompt caching, which every active Claude model supports.